# How to audit your skills in Claude Code

Skills in Claude Code cost context, so it helps to see which ones you use and adjust their visibility.

1. **Measure.** Run `/skill-doctor` to see what each skill costs in context and how often it gets used. Its purpose is to help you find skills to turn off. You need Claude Code v2.1.252 or later and feature-flag fetching.
2. **Open the list.** `/skills` shows the available skills. Start typing to filter by name, description, or source, and press `t` to sort by token count.
3. **Change visibility.** `Space` or `Enter` cycles a skill's visibility to Claude and to the `/` menu.
4. **Save.** `Esc` saves and closes the list.

Three kinds of skill cannot be cycled: plugin skills, skills whose frontmatter sets `disable-model-invocation: true`, and skills with a `skillOverrides` entry in managed settings or the `--settings` flag.

Some of Claude Code's commands are themselves skills. `/run` launches and drives your project's app so that you see a change working and not only its tests passing. `/run-skill-generator` writes a per-project skill from which `/run` and `/verify` learn to build, launch, and drive the app from a clean environment.

`/slides [brief]` is another, and it can be absent for reasons of its own. It creates a new Claude Slides artifact filled from your brief, as in `/slides a quarterly review of the platform team`. The command appears only on v2.1.265 or later, in a session with artifacts available, and on an account that has the Slides template. Claude Desktop on a third-party provider follows separate requirements.